**Thinking blocks and `cache_control`**

Thinking blocks, which hold the reasoning Claude returns when thinking is used, cannot be explicitly marked with `cache_control`, the field that sets prompt cache breakpoints on the Claude API. They still get cached as part of the request content when you make subsequent calls with tool results. The common case is tool use, where the application passes thinking blocks back to continue the conversation. No explicit `cache_control` markers are required for this caching behavior to occur.